**`claude_security_scan_project_asset_removed`**

The activity type `claude_security_scan_project_asset_removed` (object `ClaudeSecurityScanProjectAssetRemoved`) records that a repository was removed from a Claude Security scan project. It is part of the Claude Compliance API activity feed, served by `GET /v1/compliance/activities`. The activity carries `actor`, `asset_id` for the repository, `workspace_id`, and `scan_project_id`, which here means the scan project that the repository was removed from, such as "spj_...".